**I assumed old versions of a memory in a Claude Managed Agents memory store could be deleted the same way the memory can. I see no such method. What am I missing?**

Memory versions have neither delete nor archive. Their beta methods in Python and TypeScript, under `client.beta`, are only `memory_stores.memory_versions.list`, `retrieve` and `redact`. Go has `MemoryStores.MemoryVersions.List`, `Get` and `Redact`.

Individual memories have a different set: `memory_stores.memories.create`, `retrieve`, `update`, `list` and `delete`, with no archive. In Go these are `MemoryStores.Memories.New`, `Get`, `Update`, `List` and `Delete`.

Memory store endpoints use the beta header `agent-memory-2026-07-22`, which the SDK sets. Adding `managed-agents-2026-04-01` to the same request returns a 400.